The civil mode of `/claim-chart`, a skill in the litigation-legal plugin of Anthropic's claude-for-legal repository, charts the elements of a cause of action or defense and colors spreadsheet cells by state. A `supported` cell is white. Cells that are `partial` or `disputed` are yellow, `needs-discovery` cells are orange, and `gap` cells are red. Civil mode is selected with the `--civil` flag.